**Postmortem: two failures after a Ruby release that trimmed the fallback list**

*System.* A tutoring app calls Claude through the Ruby SDK with `Anthropic::BetaRefusalFallbackMiddleware`, the beta client-side middleware that retries a refused request on a list of other models. Each student conversation has its own `Anthropic::BetaFallbackState`, passed with `request_options: {fallback_state: state}`. That per-conversation scope was sound. A single state for a wider group is also valid when the whole group should switch models at once.

*Failure 1: resumed conversations raised errors.* The state is kept in memory only, so the app saved `state.index` with each conversation and set it on a new state after a restart. The release cut the list from three entries to one, and conversations that had reached the last entry of the old list broke. The saved value is a position in the list, and a state used with a shorter list raises an error. We now discard saved indexes whenever the list shrinks.

*Failure 2: a summary script couldn't replay transcripts.* The script used a plain client with no middleware. Such a client sends the `fallback` blocks (the markers of each model handover) in the history as they are, and the API then needs a `server-side-fallback` beta on the request. We registered the middleware on that client too, since it strips the blocks.

*Note for services in other languages.* The index has a different name in some SDKs:

| SDK | Accessor |
| --- | --- |
| Ruby, Python, TypeScript, PHP | `index` |
| C# | `Index` |
| Go | `Index()`, `SetIndex()` |
| Java | `index()` |